**Q: Manual "Update" works on our GitHub-synced Claude plugin marketplace, but switching on "Sync automatically" says "Cannot access repository." The app is installed. What else could it be?**

On Claude Team and Enterprise plans, turning on "Sync automatically" creates a webhook on the repository, which leads to two likely causes.

First, you may lack admin access. Creating the webhook requires admin-level access to the repo through your personal GitHub connection. Ask a repository admin to enable the toggle, or have your GitHub access upgraded.

Second, the Claude GitHub App's Webhooks permission may be unapproved. On older installations, GitHub shows a "Claude is requesting updated permissions" prompt. A repository or organization admin needs to approve the Webhooks (Read & Write) permission on the installation.